**The `model-context-window-exceeded-2025-08-26` beta header**

`model-context-window-exceeded-2025-08-26` is a Claude API beta header that enables the `model_context_window_exceeded` stop reason on models earlier than Claude 4.5. That stop reason reports that Claude stopped generating because the model's context window was full. The header is unnecessary on Claude 4.5 and later models, where the Messages API can return the value without it.